**`output_config.effort` and its defaults**

`output_config.effort` is the Claude Messages API setting that controls thinking depth on Claude Opus 5.6, Claude Sonnet 5.6 and Claude Opus 5.5, where thinking is always on. Its default on those three models is `medium`. Claude Opus 5 differs and defaults to `high`. To choose a level explicitly, place `effort` inside the `output_config` object of the request body:

```json
"output_config": {
  "effort": "high"
}
```